An engineering lead asks Tomás, who is known for getting good results from Claude Code, to help the rest of the mobile team pick it up. Tomás hesitates, because he pictures himself fielding private messages all day.

The Claude Code champion kit describes a different job. A champion, meaning the teammate who uses the tool well and makes it easy for others to follow, does three things that reinforce one another: shares what they discover, acts as the person people ask, and grows the circle of active users. The role works as a multiplier on work Tomás already does. It is not a help desk or an additional support responsibility. The kit suggests setting these expectations with himself and with his lead, so Tomás can accept on the understanding that the activities fit inside a normal working week.